# Review comments on a rollout plan for Claude Desktop SSH remote sessions

The plan covers Code sessions that Claude Desktop runs over SSH, where Claude Code executes on the remote host. Five statements need changes.

> "With `sshHostSandboxUnavailable` set to `refuse`, nothing touches a host that has no working sandbox."

Claude Desktop still connects to that host and installs Claude Code on it. Before Claude Code exits, MCP servers and `SessionStart` hooks have a chance to run.

> "On accepted hosts, everything runs sandboxed."

Please list the exceptions: MCP servers on the host, hooks, `!` commands, and the session's terminal, including what Claude runs in it. `refuse` also gives no defense against the SSH user or against settings stored in that account or a repository.

> "The policy check enforces our policy on each host."

The check, present in Claude Desktop 3.6556.1 or later, only relays what Claude Code on the host says about itself, and failing it blocks nothing. It passes once one deny or ask rule sent with our policy is listed as managed policy, even if the host's managed settings provided that rule or replace other parts of our policy.

> "No warning and no event means the policy applies."

Both stay absent when the host's Claude Code version doesn't report permission rules. They also stay absent for a policy without deny or ask rules, unless Claude Code reports on its own that it omitted the policy. After Claude Desktop restarts, the warning returns only when Claude Code has answered again.

> "We set `otlpDesktopLogLevel` to `off` and alert on failed checks."

These conflict. Events for failed sandbox and policy checks need `otlpEndpoint` set and a log level other than `off`. Filter on the `service.name` value `claude-desktop`.